**Briefing: From Health Indicator to Diagnosis**

**Subject.** The metrics-review skill in the product-management plugin of Anthropic's knowledge-work-plugins GitHub repository separates metrics that show product health from metrics that investigate a change in it.

**The two levels.** L1 metrics are health indicators, the 5-7 metrics that together paint a complete picture across acquisition, activation, engagement, retention, monetization and satisfaction. L2 metrics are diagnostic and are used when an L1 metric changes. They include conversion at each funnel step, usage and adoption of individual features, breakdowns by plan, company size, geography or user role, performance figures (page load time, error rate, API latency), and engagement by feature, page or content type.

**When the question is active usage.** DAU, WAU and MAU count unique users performing a qualifying action in a day, week or month. The skill warns that the definition of "active" needs care, because a login, a page view and a core action tell different stories.

**When the question is retention.** The skill plots curves by cohort and reads their shape. An early drop-off points to activation, a steady decline points to engagement, and a curve that flattens is good because a stable base is being retained. Better retention in newer cohorts than in older ones means product improvements are working. Curves should also be split by activation behavior, for example users who completed onboarding against those who did not, or users of a given feature against non-users.

**When the question is conversion.** For movement between stages, the advice is to measure every step of the full funnel, treat the largest drop-offs as the highest-leverage opportunities, segment by source, plan and user type, and follow the rates over time.